**Q: Besides changing the hostname, what can knock a live Sign in with Claude app back to test users only?**

Three things. The first is a homepage hostname that contains or imitates `claude` or `anthropic`. The second is Anthropic declining a change that you made to the OAuth app, such as a new name or logo. The third is time: if Anthropic hasn't approved the change after 14 days, only test users can sign in. Making another edit doesn't buy more time, because a further change doesn't restart the 14 days.

Test users are the people listed under **Test users** on the app's **Settings** tab in the Claude Console, up to 10. Sign in with Claude is a beta service.